**Claude Code: both AGENTS.md and CLAUDE.md in one repo?**

*We keep both files. Can I make Claude load the two of them, or ignore AGENTS.md altogether?*

Either is possible. Open the Claude Code configuration with this command:

```
/config
```

Then change the **Project instructions** setting. It lets you have Claude read both `AGENTS.md` and `CLAUDE.md`, or only `CLAUDE.md`.

For background, `AGENTS.md` holds project instructions written for AI coding agents, and `CLAUDE.md` holds the instructions you write for Claude. When a repository has an `AGENTS.md` and no `CLAUDE.md`, Claude reads `AGENTS.md` as its project instructions. Reading `AGENTS.md` directly requires Claude Code v2.1.277 or later, and in sessions where Claude can't read it you import it from a `CLAUDE.md`.